**Backend access from an email agent component**

A custom component in the anthropics/claude-agent-sdk-demos email agent sometimes needs more than rendering. It may have to load or save stored state, start an action and await its `ActionResult`, alert the user, or record a log entry. The specified TypeScript design offers these through lifecycle hooks, for components that need them. State access uses `uiState.get<T>(stateId)` and `uiState.set<T>(stateId, data)`, alerts use `notify(message, type?)`, and logging uses `log(message, data?)`. All of them, plus the method below, belong to `ComponentContext`.

```typescript
triggerAction(templateId: string, params: Record<string, unknown>): Promise<ActionResult>;
```